# Choosing how to stop an action in Claude Code

Several mechanisms can keep Claude from doing something in Claude Code, and they differ in strength and reach.

**To redirect one action and keep the work going,** answer **No** on the permission prompt and attach a comment. Claude Code hands the comment to Claude as the reason for the denial, and Claude continues. A comment on **Yes** behaves differently: the action runs, and Claude receives the note after the result.

**To halt the current turn,** pick **No** and leave out the comment. On a prompt from the main conversation, that stops the turn.

**To block a family of commands while keeping the tool,** write a scoped deny rule such as `Bash(rm *)`. Claude still has Bash, and Claude Code refuses matching calls when Claude tries them.

**To take a tool away altogether,** deny its bare name, as in `Bash`. The tool disappears from Claude's context. If you add the rule partway through a session, the tool can't be called from Claude's next tool call onward. `EndConversation` is the exception and stays as long as any other tool does.

**To influence what Claude attempts,** write instructions in the prompt or in `CLAUDE.md`. These are guidance only. Claude Code, not the model, enforces permission rules, and such text leaves the rules unchanged. Access is granted or revoked through `/permissions`, permission rules, a permission mode, or a PreToolUse hook.

Leaving an action off your allow rules doesn't count as blocking it. Rules pre-approve, deny, or require approval for the specific actions that they match, and an unmatched action may still run under settings such as the session's permission mode.